**Q: How do I switch reasoning off on Claude Mythos 5.2 for easy prompts, or at least cap it?**

Thinking on Claude Mythos 5.2 is always on, so the control you have is how much of it happens. The model uses adaptive thinking, which means it decides for itself how much to think. You steer that decision with the effort parameter, whose default for this model on the Claude API is `high`.

If by "cap" you mean a manual token budget, you are thinking of extended thinking, the `budget_tokens` mode. That mode belongs to earlier models. For Claude Mythos 5.2, adjust effort. Thinking effort is also one of the factors behind actual latency, along with prompt length and output length.